An API version applies to every request made to the Claude API. In the Anthropic Python SDK (the `anthropic` package), that API version is tied to the SDK's major version: requests use whichever API version was current when that major version was released. The API version and the package version are separate identifiers, and the package's major version determines the API version that requests use.